Claude in Microsoft Foundry has a single payment model, which is arrears (postpaid), with no prepaid credits. Usage is measured for billing in Claude Consumption Units (CCUs). Anthropic passes the CCU quantity to the Azure Marketplace hourly, while invoicing happens once a month. That quantity is metered before tax, and handling the tax is the Azure Marketplace's responsibility.